Removing an address from **Test users** on a Sign in with Claude app (beta) takes that person off the list of people allowed to sign in during testing. It doesn't guarantee that existing tokens stop working. Any that your app already holds for that person might go on working until they expire, so don't treat the edit in the Claude Console as an immediate cutoff.